The error text "cannot delete/archive while running" accompanies an HTTP 400 from `sessions.archive()` or `sessions.delete()` in Claude Managed Agents. It affects clients that leave the event stream loop on `session.status_idle` and make the cleanup call at once. The server-sent events (SSE) stream emits the idle event slightly before the session's queryable status is updated, so the call can land while the status still says running. The failure is intermittent, and polling `sessions.retrieve()` before the call avoids this race.